**Q: How does Claude Code Action v1.0 know which pull request I want reviewed when I give it a prompt?**

You tell it in the prompt. The Claude Code Action migration guide flags this as important: for PR reviews, always include the repository and PR context in the `prompt` input so that Claude knows which PR to review. Its examples put a `REPO:` line and a `PR NUMBER:` line, filled from GitHub context variables, ahead of the task text:

```yaml
prompt: |
  REPO: ${{ github.repository }}
  PR NUMBER: ${{ github.event.pull_request.number }}

  Review this PR for security issues
```